Having wired Claude into a personal github.com project with one command, Lerato tries to repeat the trick at work, where she is a DevOps engineer. Her employer's code sits on GitHub Enterprise Server (GHES), a self-hosted GitHub instance.

Claude Code's `/install-github-app` command is for github.com only. On GHES, the admin setup flow on claude.ai takes its place: someone with the Owner or Primary Owner role, and permission to create GitHub Apps on the instance, connects it once under **Organization settings > Git providers**.

Lerato also wants Claude in GitHub Actions. That is supported on GHES but requires manual workflow setup. She adapts the example workflow at `https://github.com/anthropics/claude-code-action/blob/main/examples/claude.yml` by hand for her instance. The GHES connection is available on Team and Enterprise plans.